A developer of a bug-tracker integration has finished the token-endpoint code that accepts signed agent tokens from Claude Managed Agents. Her OAuth authorization server's published metadata still says nothing about it.

These tokens are workload authorization grants: short-lived JWTs identifying an agent, in beta and available by request. Supporting them involves two metadata fields. She adds `urn:ietf:params:oauth:grant-type:jwt-bearer` to `grant_types_supported`. Optionally, she advertises support for the grants by adding `urn:ietf:params:oauth:grant-profile:wag` to `authorization_grant_profiles_supported`.

The excerpt shows only the added values, which go alongside whatever the metadata already lists:

```json
{
  "grant_types_supported": [
    "urn:ietf:params:oauth:grant-type:jwt-bearer"
  ],
  "authorization_grant_profiles_supported": [
    "urn:ietf:params:oauth:grant-profile:wag"
  ]
}
```

Both values belong in the authorization server metadata, part of the metadata through which Anthropic discovers the token endpoint.